The outer `tool_result` block is the wrapper that carries a tool's returned content to Claude. Neither the Go nor the Java tool runner (both beta features of the Claude SDKs) currently lets code set `cache_control`, the prompt caching field, on that wrapper. Both SDKs do allow it one level down, on the text block that the tool's own function returns.

```go
OfText: &anthropic.BetaTextBlockParam{
	Text:         fmt.Sprintf("Found 3 documents matching: %s", input.Query),
	CacheControl: anthropic.NewBetaCacheControlEphemeralParam(),
},
```

```java
BetaTextBlockParam.builder()
    .text(largeResult)
    .cacheControl(BetaCacheControlEphemeral.builder().build())
    .build()
```

In each language, this code sits inside the tool's handler or lambda.